Before writing any code, the C# developer behind a school-bus routing product drafts a request to Anthropic asking for permission to receive push notices about district approvals.

The request is probably unnecessary. These notices come through organization webhooks, and an organization approved to offer Enterprise Frontier Safeguards (EFS) usually doesn't have to ask for access. They are available only on Claude Platform.

To subscribe through the API, the developer lists `user_profile.program_status_updated` in the endpoint's `enabled_events`, which C# and Go name `EnabledEvents` and Java and PHP name `enabledEvents`. Choosing **Program status updated** for the endpoint in the Claude Console does the same thing. Should registering the endpoint return a 403 or 404 error, the documented webhook registration fixes are the next step. The receiver also needs to verify signatures and handle duplicate events.